The webhook delivery timeout limits how long an HTTP handler can hold a Claude Managed Agents webhook request open, and a session run takes longer than that limit allows. This matters for a self-hosted worker woken by `session.status_run_started`. Its handler must not `await` the drain (the loop that claims and services queued work items) before responding. The correct order is to acknowledge the delivery, launch the drain as a background task, and keep the process running until that task has finished.